**Using Claude on Google Cloud, the Anthropic-managed setup. Delete user profile: URL and auth?**

The URL is on `claude.googleapis.com` and includes your Google Cloud project, and the bearer token comes from `gcloud`:

```bash
curl https://claude.googleapis.com/v1/projects/$ANTHROPIC_GOOGLE_CLOUD_PROJECT/locations/global/claudeOrganization/invoke/v1/user_profiles/$USER_PROFILE_ID \
    -X DELETE \
    -H 'anthropic-version: 2026-10-21' \
    -H "Authorization: Bearer $(gcloud auth application-default print-access-token)"
```

Set `ANTHROPIC_GOOGLE_CLOUD_PROJECT` to your project and `USER_PROFILE_ID` to the profile's `uprof_...` ID. The endpoint path `/v1/user_profiles/$USER_PROFILE_ID` follows the `/locations/global/claudeOrganization/invoke` portion, and `gcloud auth application-default print-access-token` supplies the token inline. Your application should stop sending that profile's ID before the delete.